**Got a bash `tool_use` block from Claude with no `command` in it, only `{"restart": true}`. Bug?**

It's a valid call. The Claude bash tool (`bash_20250124`) sends either a `command` to run or `restart` set to `true`, so your handler needs both branches. Loop over `response.content`, pick the blocks whose type is `tool_use` and whose name is `bash`, and check `restart` first. On a restart, kill the shell process, wait for it, start a new one, and return a confirmation. Otherwise, run the command and use its output. In Python, with `bash_session` as your persistent shell wrapper:

```python
for content in response.content:
    if content.type == "tool_use" and content.name == "bash":
        if content.input.get("restart"):
            bash_session.restart()
            result = "Bash session restarted"
        else:
            command = content.input.get("command")
            result = bash_session.execute_command(command)
```

A restarted session loses its working directory, environment variables and running processes.